**Q: A colleague told me Claude Opus 4.1 is still a fully current model as far as Anthropic's Foundry TypeScript SDK is concerned. I thought I saw it flagged somewhere. Who's right?**

Your memory is correct. The Anthropic Foundry SDK for TypeScript marked Claude Opus 4.1 as deprecated in version 0.3.0, which came out on 2026-06-05. That change was listed among the release's API features, next to the addition of middleware support in the client. Your colleague may be thinking of version 0.2.0 (2025-11-18), the release that added the Foundry SDK, which came before the deprecation mark. As of 0.3.0, the SDK's designation for Claude Opus 4.1 was deprecated.